`test-fixtures/corpus/threads/INC-2035.md` is a file in the GitHub repository anthropics/oncall-kit, and it is a fictional test fixture. The label appears in its title line:

```
# INC-2035 — 2026-07-02 (FICTIONAL — test fixture)
```

The body is a made-up incident thread. It opens with a bot alert that `runner-orphans` is firing, then moves through investigation, a root cause and a fix, and ends with a resolution message. Mel Ortiz, the responder named in it, is sample data, as are the dates and incident details. None of it records a real incident.